**Tunnel token and TLS private keys in MCP tunnels on Claude Platform**

The tunnel token and the TLS private keys of an MCP tunnel on Claude Platform (research preview) are both high-value secrets. An attacker who gets the token **and** one of the private keys could impersonate your proxy, the component in your network that terminates inner TLS and routes requests to your Model Context Protocol (MCP) servers. That impersonation would let the attacker read MCP request payloads. Securing both is your organization's responsibility.